Among its useful patterns, the `edgartools-sec-data` skill in anthropics/cwc-workshops lists two for research with the `edgartools` package. The year-over-year risk-factor diff pulls Item 1A (Risk Factors) from this year's and last year's 10-K and compares them; the list of 10-K filings is sorted, so the first two entries are the ones to take. The insider activity pattern lists Form 4 insider transaction filings.

```python
from edgar import Company

company = Company("NVDA")
company.get_filings(form="10-K")   # sorted; take the first two
company.get_filings(form="4")      # Form 4 insider transaction filings
```